**Anatomy of the preserved-thinking 400, clause by clause**

On Claude models with preserved thinking, such as Claude Fable 5.2 and Claude Haiku 5.5, each `thinking` block carries a `signature` that records the system prompt, tools and messages before it. The API checks that record when the block is replayed. A Messages API request that sends the beta header `thinking-binding-controls-2026-08-01` and sets `prefix_mismatch_behavior` to `"error"` receives this kind of message when a block fails:

```text
messages.7.content.0: Invalid `signature` in `thinking` block. The block is bound to a different conversation. Remove the block, or set `thinking.block_binding.prefix_mismatch_behavior` to "drop_block". Content that preceded this block when it was created is missing from this request, starting at `messages.2`.
```

1. `messages.7.content.0` locates the thinking block that failed.
2. "The block is bound to a different conversation" explains why the signature is invalid.
3. The next sentence lists two ways forward: take the block out, or switch the behavior to `"drop_block"`.
4. The last sentence points at the first changed path, here `messages.2`. Its wording depends on the kind of edit, and some messages omit it, so a parser cannot require it.

The text is the diagnosis of the unpublished `anthropic-thinking-prefix-mismatch` response header written out in words, which serves code that never sees headers. The rejection happens before the model generates anything, and an unchanged body fails in the same way on every retry.

Among the response signals, this message ranks third for reliability. The `input_transformations` body field is the contract and ranks first, and the diagnosis header ranks second. All three confirm and explain a break. The detector is `prefix_diff.py`, a script that compares consecutive requests and reads nothing except what your harness sent.